**Why Claude is told not to guess an owner's writing voice**

Generic copy is what a business owner wants to get away from, and guessing at the owner's personality produces exactly that. Owners also notice quickly when the voice shifts from one skill to another, which matters because replies are sent in their name. For these reasons Claude is instructed to read the owner's shared voice profile first and, if there is none, to use a plain, neutral register and state that the profile is missing. This instruction comes from the reply-drafting reference of the inbox-manager skill in Anthropic's Small Business plugin.